**Keeping the same agent when returning to a conversation**

Someone who ran a Claude Code conversation with an `--agent` value no longer had to supply that value again when coming back to it, as of February 5, 2026. Version 2.1.32 made the earlier conversation's `--agent` value carry over by default. The flag whose behavior changed to do this was `--resume`.